**Always required: what the value is needed for**

**Always required** is the value that a connector listing's **Authentication requirement** must have before the connector can let people sign up with Claude, a beta capability. Two further conditions go with it. The connector has to be a remote one, and Claude must present no form before it connects, such as a region picker or a field for a server URL.